**Our identity provider signs with ES384. I assumed Claude Platform OAuth was RS256-only, so do we need new keys?**

ES384 is accepted, so the algorithm is no reason to change keys. Claude Platform OAuth (beta) allows nine signing algorithms for the client assertion, the JWT that authenticates your app to `auth.claude.com`:

- `RS256`, `RS384`, `RS512`
- `ES256`, `ES384`, `ES512`
- `PS256`, `PS384`, `PS512`

Workload Identity Federation uses the same list. `auth.claude.com` rejects every algorithm outside it. The rejected ones include `none` and the HMAC algorithms `HS256`, `HS384` and `HS512`.